**Zoom Team Chat API tags with eight operations or fewer**

Two tags (endpoint groups) of the Zoom Team Chat API hold a single operation each: IM Chat and Invitations. Chat Sessions and Reports have two each, while Chat Emoji, Chat Reminder and Contacts have three each. Chat Files has four and Legal Hold has six. Seven operations belong to Chat Channel Mention Group and another seven to Chat Migration, and IM Groups has eight. These counts appear in the tag index of `references/team-chat.md`, the Team Chat reference of the partner-built Zoom plugin in anthropics/knowledge-work-plugins.